An `allowed_hosts` list with no hosts in it leaves the web tools of Claude Managed Agents with nothing to return under `limited` networking. No `web_fetch` call produces a page, and no `web_search` call produces a search result. That remains true for the environment below, because `allow_package_managers` and `allow_mcp_servers` add no hosts for these two tools:

```json
{
  "networking": {
    "type": "limited",
    "allow_package_managers": true,
    "allow_mcp_servers": true
  }
}
```